**Q: I thought Claude's context editing only dealt with tool results. My agent uses extended thinking, so do I have to manage those blocks some other way?**

Context editing covers thinking too. In Claude 4 models it automatically manages context with two strategies, and the second one, thinking management, has the identifier `clear_thinking_20251015`. It manages extended thinking blocks. One condition applies: this strategy requires thinking to be enabled, which your agent already satisfies. The strategy you had in mind is tool use clearing, `clear_tool_uses_20250919`, which clears old tool results when the context grows large. Context editing comes with configurable triggers and retention policies, and its purpose is to keep long sessions manageable.